**`BetaAnalyticsChatCoworkUnifiedMetrics` (Claude API, beta organization Analytics)**

`BetaAnalyticsChatCoworkUnifiedMetrics` is an object in the Claude API's beta organization Analytics API that holds activity in Chat and Cowork unified for one user on one day. Its `chat` part holds chat activity and its `sessions` part holds Cowork session activity. Two related objects cover activity recorded while members had Chat and Cowork unified turned on: `BetaAnalyticsChatCoworkUnifiedChatMetrics` for chat activity and `BetaAnalyticsChatCoworkUnifiedSessionsMetrics` for Cowork session activity.

```
BetaAnalyticsChatCoworkUnifiedMetrics object
BetaAnalyticsChatCoworkUnifiedChatMetrics object
BetaAnalyticsChatCoworkUnifiedSessionsMetrics object
```